Lucía leads a team shipping a Model Context Protocol (MCP) client for architects. She fixed a bug in which long lists of resources were cut off after the first batch, and now she needs to know which other calls could hide the same problem.

Four MCP operations support pagination, the mechanism by which a server returns list results in smaller chunks. Specification version 2026-07-28 names them:

| Operation | Purpose |
|---|---|
| `resources/list` | List available resources |
| `resources/templates/list` | List resource templates |
| `prompts/list` | List available prompts |
| `tools/list` | List available tools |

Lucía has handled `resources/list`, so three remain: templates, prompts and tools. All four follow the same model. The response may include `nextCursor`, an opaque token, and the client passes it back as `params.cursor` to fetch the next page.